**Which thread helper calls stay local**

While tracing network traffic from an app built on Claude API message threads (beta), you will see that some SDK helper calls produce no request at all. Changing fields with `update` is one. Two more behave this way. Adding messages without sending them is done by `thread.append(...)`, spelled `thread.Append(...)` in C# and Go and `$thread->append(...)` in PHP. Copying the conversation, fields and request options is done by `thread.fork()`, which C# and Go call `thread.Fork()`, PHP calls `$thread->fork()` and Ruby calls `thread.fork`.